# Design note: a status board for plugin marketplaces

**Goal.** An internal board for a Claude Enterprise organization shows one row per plugin marketplace. Each row is filled by a call to Get Plugin Marketplace in the Claude Plugins API, `GET /v1/organizations/plugin_marketplaces/{marketplace_id}`. The design cannot be reused for Claude Platform (Claude Console) organizations or organizations with HIPAA readiness enabled, where the Plugins API is not available.

**Data.** Each call yields a `BetaPluginMarketplace` object. The fields seen in the example 200 response are `id`, `name`, `type`, `owner`, `source`, `created_at`, `default_installation_preference`, `sync_status`, `last_sync_ended_at` and `last_sync_read_sha`. The example marketplace would appear on the board with these values:

| Field | Example value |
|---|---|
| `name` | `"engineering-tools"` |
| `type` | `"plugin_marketplace"` |
| `owner` | `{"type": "organization"}` |
| `source` | `"directory"` |
| `sync_status` | `"success"` |
| `default_installation_preference` | `"auto_install"` |

The renderer has to treat `owner` as an object and read its inner `type`, which is separate from the top-level `type`.

**Request volume.** The rate limit is 300 requests per minute, and the endpoint shares it with every other Plugins API `GET` request and with validation requests. Usage is counted against the organization in which the key was created. For a key that has no organization of its own, it is counted against the parent organization.

Suppose the board tracks 40 marketplaces. Refreshing all of them every 10 seconds takes 240 requests per minute and leaves 60 for other Plugins API reads and validations in that organization. A refresh once per minute takes 40 and leaves 260, so the board uses the slower interval.